A file referenced from `AGENTS.md` can fail to load in Claude Code without any question being asked. That happens when the `@path` import points outside the working directory and you haven't previously approved external imports for the project, because an `AGENTS.md` read through the **Project instructions** setting never prompts for that approval. The approval request comes from the other file type: with such an import in a `CLAUDE.md`, Claude Code asks as an interactive terminal session starts.